**Are there platforms where a whole model family is missing from async tools support?**

There are two, and the gaps involve Claude Mythos and Claude Fable. Async tools are the Messages API feature that lets Claude go on working while a slow tool call is still running.

Claude Mythos is absent from Claude Platform on AWS and from Microsoft Foundry (hosted on Azure). Neither lists Claude Mythos 5.2, 5.1 or 5 for the feature.

Claude Fable is absent from just one: Microsoft Foundry (hosted on Azure). Every other platform that offers async tools lists at least one Claude Fable model. So Azure-hosted Foundry lacks both families, while Claude Platform on AWS lacks only Claude Mythos and supports Claude Fable 5.2, 5.1 and 5.